**What must exist before Sections 8-11 can be written**

Writing the operational and statistical part of a protocol depends on earlier output and on one script. Sections 1-5 have to be in `waypoints/02_protocol_foundation.md` and Sections 6-7 in `waypoints/03_protocol_intervention.md`. The file `waypoints/01_clinical_research_summary.json` is needed too. Two metadata files carry conditions: `waypoints/intervention_metadata.json` needs the `protocol_template` field set in Step 2, and `waypoints/02_protocol_metadata.json` has to show `step_3_status: "completed"`. Sizing the trial calls for `scripts/sample_size_calculator.py`. Together, these six files are the prerequisites of Step 4 of the clinical-trial-protocol skill in Anthropic's life-sciences repository.